The review-reputation skill in Anthropic's Small Business plugin has a fallback for when the owner has no review export: fetch the business's public review pages and read what renders. The skill describes this as useful but partial, because pages truncate, paginate and reorder. Claude is told to say so in the Sources block, the list of pulled data at the end of each run, and not to present a partial pull as complete. Reviews that the owner pastes into the chat are also accepted, tagged `[Review]`, and used.